List User Activity, the Claude API endpoint at `GET /v1/organizations/analytics/users`, places five counts directly on each row rather than inside a product object such as `chat_metrics`. They are `web_search_count`, `connector_file_download_count`, `connector_file_upload_count`, `claude_apps_tagged_request_count` and `distinct_user_count`. The endpoint is open to organizations on a Claude Enterprise plan and needs an API key with the `read:analytics` scope. An excerpt of the example row:

```json
{
  "claude_apps_tagged_request_count": 0,
  "connector_file_download_count": 0,
  "connector_file_upload_count": 0,
  "distinct_user_count": 0,
  "web_search_count": 0
}
```